Five Claude SDKs cover all pages of a list through a named method that follows `next_page` automatically, forward only. For sessions in the beta Sessions API, Ruby code calls `client.beta.sessions.list.auto_paging_each` and PHP code calls `$client->beta->sessions->list()->pagingEachItem()`. In C#, the list call is awaited first: `(await client.Beta.Sessions.List()).Paginate()`. Java chains the pager onto the list call with `client.beta().sessions().list().autoPager()`. Go has a dedicated listing method, `client.Beta.Sessions.ListAutoPaging()`.